# Decision Guide: Does the mcp-builder v1 Node/TypeScript Guide Fit This Project?

The file `skills/mcp-builder/reference/node_mcp_server.md` in Anthropic's `anthropics/skills` repository explains how to implement MCP (Model Context Protocol) servers in Node and TypeScript. Four questions settle whether and how to use it.

**1. Is the server new?** If so, use the v2 guide. This file documents v1 of the TypeScript SDK, `@modelcontextprotocol/sdk`, and states: "Use it only for projects that already depend on v1."

**2. Does the project's code resemble the guide's?** The guide's key imports for v1 are these five:

- `McpServer` from `@modelcontextprotocol/sdk/server/mcp.js`
- `StreamableHTTPServerTransport` from `@modelcontextprotocol/sdk/server/streamableHttp.js`
- `StdioServerTransport` from `@modelcontextprotocol/sdk/server/stdio.js`
- `express` from `express`
- `z` from `zod`

The first is the server class, the next two are transports, and `z` comes from Zod, the library used for validation schemas.

**3. Is the problem among its topics?** The guide offers best practices and examples in six areas. It explains how to structure the project, how to set up the server, which patterns to use for tool registration, how to validate input with Zod and how to handle errors, and it supplies complete working examples.

**4. Does the folder layout need adjusting?** Compare the project root with the structure that the guide prescribes. `package.json`, `tsconfig.json` and `README.md` belong at the top level. Code that developers write goes in `src/`. Built JavaScript goes in `dist/`, where the entry point is `dist/index.js`.

A project that already depends on v1 and needs help in one of those six areas is the guide's intended reader.